A backend developer's application on the Claude Platform sends ordinary message requests, uploads files, runs code in containers and submits overnight bulk jobs. He needs to know which of these fall under the misuse monitoring that his company is adopting.

On the Claude Platform, Anthropic's Enterprise Frontier Safeguards (EFS), which detects sophisticated misuse while remaining compatible with zero data retention, covers Messages API requests. It doesn't cover data that other features store, such as code execution containers and Files API uploads. The Batch API and Claude Managed Agents aren't supported.

For his application, the Messages API calls are covered, the uploaded files and container data are not, and any jobs sent through the Batch API fall outside what EFS supports.